What happens when an agent names a model that the server can't locate? On self-hosted Claude Managed Agents with model calls going to the Claude API (`anthropic`) or Amazon Bedrock (`bedrock`), the save itself fails. This can come up with a model newer than the server's release, which the server looks for in the provider's model list. The error text to watch for is:

```text
model is not supported
```